Planning next year's roadmap, platform lead Henrik lists the protocol features his internal Model Context Protocol (MCP) integrations depend on. One of them lets servers ask clients which folders to work in, and a colleague heard it was going away immediately.

The feature is roots, and the colleague is only partly right. As of MCP protocol version 2026-07-28, three types were deprecated under SEP-2577: `ListRootsRequest` (the server's `roots/list` request), `ListRootsResult` (the client's answer) and `Root` (a single directory or file the server can operate on). Deprecation did not remove them. All three remain in the specification for at least twelve months.

Henrik can mark every integration that sends or answers `roots/list` as relying on a deprecated feature and check MCP's deprecated features registry for details.